Long after a covering checkpoint was due, an event's inclusion proof still cannot be fetched from the beta Access Transparency transparency log, even though the Activity Feed gave the event a position. Escalate this situation. The position merely points into the log and proves nothing alone, which is why inclusion must be verified before an event counts as committed. On Compliance API events, that pointer is named `transparency_log_leaf_index`.